`PermissionRequest` hooks in Claude Code stopped running agent-type hooks as of version 2.1.280. Anthropic's stated reason was that an agent-type hook's answer could never allow or deny the permission request. After the change, an agent-type hook placed on `PermissionRequest` produces an error, and that error points the user to command or http hooks.